**I thought "Always allow" for widget messages existed only in Code sessions. Why are people seeing it in chats now?**

That changed in Claude Desktop on 3P 20.12914.0. From that version, when an MCP App (a connector's interactive widget) sends Claude a message in a chat or a task, the question the user sees offers **Always allow** too. After a user picks it, Claude acts on that widget's messages with no click, across every open chat, task, and Code session. An **Always allow** that the user granted in a Code session before updating also counts in chats and tasks afterward.

An administrator removes the option by setting either `mcpPersistentAlwaysAllowEnabled` or `mcpWriteToolsAlwaysAllowEnabled` to `false`.